**Finding the biggest prompt caching gain in a Claude application**

Claude's prompt caching pays off on content that is resent unchanged, so the parts of an API request that stay the same from call to call are the ones worth marking. Two parts seldom change, and they frequently account for the largest benefit: the tool definitions and the system prompt. Putting `cache_control` on the final tool in the list and on the system prompt block caches the two of them. The system prompt block looks like this:

```json
{"type": "text", "text": "Long system prompt ...", "cache_control": {"type": "ephemeral"}}
```